Which offices or regions have the best experience with a specific application, and which have the worst? The Zscaler plugin for Claude answers that with data from ZDX (digital experience), setting locations, departments and geolocations side by side through its `zdx-compare-location-experience` skill. A slash command in the plugin performs a comparison of this kind as well, across locations, departments or geolocations, and it is called `/compare-locations`.